Amara maintains an LLM gateway for an online retailer. She added a step that scans Claude Code request bodies and rewrites parts of them, and she also tightened the list of headers the gateway passes along. By the next morning developers were reporting `400` errors.

Both changes can cause this. Claude Code capabilities that add a request body field pair that field with a beta header, and the two must travel together to the upstream, the service that receives the forwarded request. The pairing breaks and produces `400` errors when a gateway strips the header but passes the body, or when it forwards an Anthropic-format body to an upstream with a different schema.

Rewriting or redacting bodies for content inspection breaks the pairing the same way stripping does. Amara can keep her scanning step if it inspects without modifying, and she should forward each header together with its body field.